An open-source maintainer has been checking her documentation links by hand, opening each file in turn. She has just switched on Claude Code's experimental setting for scripted tool calls and wants a first task that shows what it does.

Code Mode, turned on with `CLAUDE_CODE_EXPERIMENTAL_CODE_MODE` set to `1`, has Claude write JavaScript that makes the tool calls, so a task with many calls in a familiar project is a good test. She sends:

```text
Read every Markdown file in this project and list the links that point to local files that don't exist.
```

The conversation shows the tool calls, not the code. To see the JavaScript behind them, she presses `Ctrl+O`, which opens the transcript viewer, and expands a **Code** row. Pressing `Ctrl+O` a second time brings her back to the conversation.